**Tried exporting something like `CMA_MCP__PRIVATE_HOSTNAMES` for self-hosted Claude Managed Agents. Is that how `mcp.private_hostnames` is set, and does it replace the allowlist?**

No on both counts. `mcp.private_hostnames` has no environment variable and no default, so it belongs in the YAML settings file. It also doesn't stand in for `mcp.allowed_hostnames`, the list of MCP server hostnames that the server can connect to. It names the hostnames from that allowlist that can resolve to a private address, so such a host appears in both:

```yaml
mcp:
  allowed_hostnames:
    - mcp.corp.example.com
  private_hostnames:
    - mcp.corp.example.com
```

Restart your servers after you edit the file.